**Q: Reading other people's finished code never sticks for me. I learn best when something walks me through one step after another. Does Anthropic teach building with Claude that way anywhere?**

Yes, through its courses. Go to https://academy.claude.com/courses, where Anthropic offers step-by-step lessons on building with Claude. That lesson format is what separates the courses from two neighboring resources: the Claude Cookbook (https://platform.claude.com/cookbook) supplies replicable code samples and implementations, while Claude Quickstarts (https://github.com/anthropics/claude-quickstarts) supplies deployable applications built with the Claude API. For a guided sequence, the courses are the match for how you like to learn.